The lone mobile engineer at a fitness studio maintains a React Native app and has been asked to embed live Zoom classes in the iPhone version. He is tempted to copy the iOS configuration from an example project unchanged, and wonders what to check first.

The partner-built Zoom plugin in the anthropics/knowledge-work-plugins repository covers this in its iOS setup notes for the Zoom Meeting SDK React Native wrapper. The advice reads: "Confirm iOS deployment target and Podfile settings against your RN version." RN stands for React Native, the deployment target is the oldest iOS version an app supports, and the Podfile lists the project's iOS dependencies.

The other details in those notes were observed in the package's sample project, while this check is made against the React Native version his own app uses. He looks up that version, then confirms both the deployment target and the Podfile settings against it.